`anthropic.MessageNewParams` is the struct that describes a Messages API request in the Anthropic Go SDK. Its `Model`, `MaxTokens` and `Messages` fields are filled in, and the value goes to `client.Messages.New` along with a context. The call returns a message and an `err`, which is checked before `message.Content` is read. The module path keeps its `/v2` suffix in the import and in `go get github.com/anthropics/anthropic-sdk-go/v2`. This program calls Claude Opus 5.6:

```go
package main

import (
	"context"
	"fmt"
	"log"

	"github.com/anthropics/anthropic-sdk-go/v2"
)

func main() {
	client := anthropic.NewClient()
	hello := anthropic.NewTextBlock("Hello, Claude")
	params := anthropic.MessageNewParams{
		Model:     anthropic.ModelClaudeOpus5_6,
		MaxTokens: 1024,
		Messages:  []anthropic.MessageParam{anthropic.NewUserMessage(hello)},
	}
	message, err := client.Messages.New(context.TODO(), params)
	if err != nil {
		log.Fatal(err)
	}
	fmt.Println(message.Content)
}
```